### Why one Claude Code connection message can carry different codes

The code in parentheses on a Claude Code connection error isn't always tied one-to-one to the wording. Both `ECONNREFUSED` and `ConnectionRefused` can accompany `Connection refused`, and both `FailedToOpenSocket` and `ENOTFOUND` can accompany `Can't reach the API server`. Version matters as well: releases earlier than v2.1.227 had no descriptive wording for these codes and printed lines like `Unable to connect to API (ECONNREFUSED)`. In later releases, a code that Claude Code has no specific wording for falls back to `Unable to connect to API` plus that code.